Network restrictions and filesystem restrictions apply to each coding task that Claude carries out when work is delegated from the browser to Anthropic-managed cloud infrastructure. The tasks are confined this way because every one of them executes inside an isolated sandbox environment. This is how Anthropic set up task execution in Claude Code on the web, which was afterwards renamed cloud sessions.